Claude Cowork is Anthropic's agentic AI system for knowledge work. It is built for creating finished work: the user gives it an objective and it manages the rest. A big job is broken into parts that run at the same time, and each part has its own subagent, a separate instance of Claude that completes that part and reports back. Claude also sets a plan at the start of a large task and can check its own results against that plan as it goes.